**What's this "Git-based brain" that Tribe AI talks about?**

It is a shared knowledge system that Tribe AI built, and "Git-based brain" is how CTO Pooja Brown described it in Anthropic's case study. As engineers make decisions, Tribe records them, so someone joining a project can plug into that context. "If you join the project, you can just plug yourself into my brain," Brown said. The problem it addresses is getting the right context to the right person without relying on more meetings, handoffs, or whatever happened to be in someone's head. Brown said that by day three, engineers placed on a team or account know exactly what they need to be doing.